The schema of `anthropic_beta_claude_tag_slack_channel`, a data source in the public beta Anthropic Terraform provider that reads a Slack channel set up for Claude Tag, lists four arguments, all optional: `betas`, `find_one_by`, `id` and `include_inherited`. It exposes five read-only attributes: `created_at`, `settings`, `slack`, `sources` and `updated_at`.

```hcl
data "anthropic_beta_claude_tag_slack_channel" "example" {
  id                = var.channel_id
  include_inherited = true
}

output "set_up_at" {
  value = data.anthropic_beta_claude_tag_slack_channel.example.created_at
}
```